**Q: My understanding is that the `/written-consent` template already covers officer authority and ratifying things officers did earlier, so I don't have to add that boilerplate. Is that right?**

Yes. The consent template in the corporate-legal plugin's `/written-consent` skill, in Anthropic's claude-for-legal repository, includes two standard "RESOLVED FURTHER" clauses for this. The first authorizes and directs the company's officers, in the name and on behalf of the company, to take all actions and to execute and deliver all documents, instruments, certificates and agreements they deem necessary or appropriate to carry out the resolutions. The second provides that actions previously taken by any officer in connection with the foregoing "are hereby ratified, confirmed and approved in all respects." Claude is still told to adapt the template to the company's precedent or seed format.